**Is the MCP connector for Managed Agents GA? Which platforms?**

It is in beta. The MCP connector, which links Model Context Protocol (MCP) servers to your agents, belongs to Claude Managed Agents and shares that product's beta status. The beta header is `managed-agents-2026-04-01`.

Four platforms offer it, each at beta level:

- Claude API
- Amazon Bedrock
- Claude Platform on AWS
- Claude Models on Google Cloud (Anthropic managed)

Amazon Bedrock and Claude Platform on AWS are listed separately, and Bedrock has its own setup: AgentCore Gateways replace MCP server URLs there, and the default permission policy is different. In the Python SDK, agents are created under the beta namespace with `client.beta.agents.create`.